A product manager at a fitness studio is writing requirements for online classes that run in the browser. Instructors want to send sharper video, members want to swap out the room behind them, and everyone wants to see the whole class at once. She asks engineering whether these features share a technical prerequisite.

They do. According to the "Web SDK Embedding" guide in the Zoom plugin, a partner-built Claude plugin in Anthropic's knowledge-work-plugins repository, SharedArrayBuffer is required in Zoom's web SDKs for three features: 720p sending, virtual backgrounds and gallery view.

For cross-origin embedding with SharedArrayBuffer, the same guide says two response headers are required, so her requirements should list them:

```
Cross-Origin-Opener-Policy: same-origin
Cross-Origin-Embedder-Policy: require-corp
```